**How to set and later change the endpoint of an Anthropic telemetry destination**

In the Anthropic Terraform provider (public beta), the `anthropic_beta_telemetry_destination` resource sends workspace spans to an OpenTelemetry collector. Its `endpoint_url` argument is the base URL of that collector's OTLP/HTTP endpoint.

1. Write the URL with `https` and a hostname, since an IP address is not allowed. If you give a port, it must be 443.
2. Remove any query string, fragment, or username and password, and keep the URL to at most 2,048 characters.
3. Add a path prefix such as `/otlp` if the collector uses one. Leave off the per-signal path `/v1/traces`, because the API appends it on delivery. For a collector that takes traces on another path, also set `traces.endpoint_url`.

```terraform
resource "anthropic_beta_telemetry_destination" "example_beta_telemetry_destination" {
  endpoint_url       = "https://gateway.example.com/otlp"
  workspaces         = { all = {} }
  headers_wo         = { authorization = "..." }
  headers_wo_version = 1
}
```

Moving the endpoint affects the request headers in `headers_wo`, whose values Terraform doesn't store. The companion `headers_wo_version` is any number you choose, and it is not itself sent to the API. Changing it makes the provider send every configured header in place and remove the others, which is also how a header is added, changed or removed.

4. When you change the scheme, host or port of `endpoint_url`, change `headers_wo_version` in the same apply, or replace the resource with `terraform apply -replace`.

If you skip step 4, the API removes all headers from the destination and `header_names`, the list of registered header names, reads back empty. The provider does not send the headers again until `headers_wo_version` changes.